`cost_usd` in the `/claude-api build-eval` workflow is a derived value, and the eval runner does not compute it. It comes from each `results.jsonl` row's `model` × `usage`, plus `judge_model` × `judge_usage` when those fields are present. Deriving cost from the recorded model means a model swap cannot carry over a stale rate. The judge fields describe the model that grades the Claude app's output; without them, up to half the real cost of a model-graded eval is invisible.